The configure command in Anthropic's hookify plugin enables or disables existing rules, and it has a set reply for the case where none exist. If the search for `.claude/hookify.*.local.md` files finds nothing, the command tells Claude to inform the user:

```
No hookify rules configured yet. Use `/hookify` to create your first rule.
```

`/hookify` is the plugin's main command, which creates rules.